**Q: Am I right that one scope covers every way of deleting Zoom Contact Center recordings, whether by queue, by user or one at a time?**

Yes, according to the granular OAuth scopes reference in the Zoom plugin for Claude, a partner-built plugin in Anthropic's knowledge-work-plugins repository. That reference maps each API endpoint to its OAuth scope, and all four recording delete endpoints point to the same one:

```
contact_center:delete:recording:admin
```

The four endpoints are Delete a recording, Delete engagement recordings, Delete queue recordings and Delete a user's recordings. None of them has a queue-specific, user-specific or engagement-specific delete scope listed, so the scope is identical whichever route you use to remove recordings.